Dynamic filtering, in which Claude writes and runs code that filters web search results before they reach the context window, adds two things to a Claude Messages API response. The code execution tool's result blocks are included, and every nested `server_tool_use` and `web_search_tool_result` pair has a `caller` field identifying the code execution call behind the search. The feature needs `web_search_20260209` or later:

```json
{"type": "web_search_20260209", "name": "web_search"}
```

It works with Claude 4.6 and later models and Claude Mythos Preview. Microsoft Foundry and Claude Models on Google Cloud (Google managed) offer only `web_search_20250305`, without dynamic filtering.